**Q: I created a channel in the Claude Tag API with Slack's ID `C05HJKL6MNP`. I use that same ID to change its settings later, correct?**

No. Requests that change settings take the Claude Tag API's own ID for the channel. In this beta API for Claude Enterprise organizations, a channel object holds both identifiers, as this excerpt shows:

```json
{
  "type": "slack_channel",
  "id": "slch_011CZkZmRt4vNq8sHbYw2KdX",
  "slack": {
    "workspace_id": "T01ABCD2EFG",
    "channel_id": "C05HJKL6MNP"
  }
}
```

Slack's channel ID, under `slack.channel_id`, is what you send at setup with `slack_channels.create`. The top-level `id`, beginning with `slch_`, is what you send to change Claude Tag settings. Save that value from the setup response, available as `channel.id` in the Python SDK.